# Glossary of web access terms for self-hosted Claude Managed Agents

**`web_search`.** The built-in tool with which an agent searches the web. A self-hosted Claude Managed Agents server leaves it off until the operator enables web tools.

**`web_fetch`.** Its companion tool, with which an agent reads a web page. It is also off by default.

**Inference provider.** The service through which both tools do their work. Once the tools are on, a query or a fetched URL may hold text taken from a session, and that text can reach the search service that the provider uses and the sites that the agent reads.

**Own MCP server.** The alternative route to the web. The built-in tools are a good fit when agents need to research a topic or read current documentation. When search queries and URLs have to stay under the operator's control, the operator gives agents web access through an MCP server of its own instead.

**Eligible URL source.** A place from which `web_fetch` accepts a URL. There are four: a user message, a custom tool result, a search result and a fetched page. The two kinds of tool result are treated differently. A link returned by a custom tool qualifies, while a link that appears only in an MCP tool result does not.

**`web_tools.max_content_tokens`.** A server setting, counted in tokens, that caps how much of each fetched page the model reads. It covers every agent on the server and has to be applied after it is added. It also works as a switch, because adding it turns web tools on.